Twenty roles came back, yet the platform engineer at a publishing house knows that his Claude Enterprise organization has more than that. He suspects a bug in his script.

The script is fine. List RBAC Roles in the Claude API (`GET /v1/organizations/rbac_roles`, available to Claude Enterprise organizations only) returns results in pages, and the optional `limit` query parameter sets the number of items per page. When `limit` is omitted it defaults to 20, which explains the count he saw. Allowed values range from 1 to 1000, so he can request a larger page:

```bash
curl "https://api.anthropic.com/v1/organizations/rbac_roles?limit=1000" \
    -H 'anthropic-version: 2026-10-21' \
    -H "Authorization: Bearer $ANTHROPIC_API_KEY"
```

If the response's `has_more` field is still `true`, further roles lie beyond that page.